**When case materials live in email and cloud storage**

Discovery materials for a matter may already be sitting in a mailbox or an online drive, with email threads in one place and contracts, amendments and invoices in another. To have Claude search them where they are stored, the lawyer connects those tools. Turning on Claude's Gmail integration and Google Drive integration gives it the ability to search all the relevant material held there.